**Q: Years of Bedrock habit here. I assume `anthropic.claude-mythos-5` is the full, official name and I should send it on Google Cloud too?**

Drop the prefix outside Bedrock. The `anthropic.` prefix on the Claude Mythos 5 model ID is specific to Amazon Bedrock, and every other platform uses the bare ID:

| Platform | Model ID |
| :---- | :---- |
| Amazon Bedrock | `anthropic.claude-mythos-5` |
| Claude Models on Google Cloud (Google managed) | `claude-mythos-5` |
| Claude Models on Google Cloud (Anthropic managed) | `claude-mythos-5` |
| Microsoft Foundry | `claude-mythos-5` |
| Claude API | `claude-mythos-5` |

Whichever Google Cloud offering you pick, the string is `claude-mythos-5`. Access to Claude Mythos 5 is limited to organizations verified through Anthropic's verification programs.